To remember which lecture notes his tutoring service has sent to Claude, a developer keeps a hand-edited spreadsheet. It has drifted out of date, and he would like the real inventory from the platform itself.

The Claude Files API, where uploaded files are stored for reuse in Messages API requests, can enumerate them. In the Anthropic TypeScript SDK (0.119.0 or later, no beta header), he iterates asynchronously over `client.files.list()` with `for await`, receiving one file object per pass through the loop:

```typescript
import Anthropic from "@anthropic-ai/sdk";

const client = new Anthropic();

for await (const f of client.files.list()) {
  console.log(`${f.id}: ${f.filename} (${f.size_bytes} bytes)`);
}
```

Each printed line gives a file's ID, name and size. Listing is a free operation, so he can rerun the script whenever he needs a current view.